"Cloud platform pricing" is the part of the Claude Platform documentation that gives Anthropic's own pricing details relevant to Claude on Amazon Bedrock. It accompanies two resources from AWS: the Amazon Bedrock pricing page (https://aws.amazon.com/bedrock/pricing/) and the Bedrock pricing guide (https://docs.aws.amazon.com/bedrock/latest/userguide/bedrock-pricing.html). Someone calling Claude through the `bedrock-runtime` endpoint therefore has pricing material from both companies.